**A cheat sheet for a new hire**

On her first Monday as a support agent at a payroll startup, Lucía is told that Claude is set up to help with tickets. She wants a sticky note listing everything she can type to start a task.

Her team uses Anthropic's Customer Support plugin, whose README says it "turns Claude into a customer support co-pilot." The plugin has five slash commands, typed with a leading slash and followed by a description of the issue:

- `/triage` categorizes, prioritizes and routes a ticket.
- `/research` investigates a customer question across multiple sources.
- `/draft-response` writes a customer-facing reply.
- `/escalate` packages an issue for engineering, product or leadership.
- `/kb-article` drafts a knowledge base article from a resolved issue.

Those five lines fit on Lucía's note, one for each kind of work that the plugin handles.